Some questions about a potentially blocking patent can only be settled by a full freedom-to-operate (FTO) study, and a first-pass triage should name them without answering them. That is why each patent surfaced during triage gets its own plain list of unresolved questions under the `fto-triage` skill. The skill belongs to the ip-legal plugin of Anthropic's claude-for-legal repository, and it tells Claude to record what a real FTO study would answer so that the gaps stay visible.